**Q: Am I right that Claude for Manufacturing can tell me how many records a cleanup would match without asking my permission first?**

Yes. The plugin's `approval-gates.md` file separates computing a figure from applying a fix. Counting how many records would join under a normalization, such as restoring leading zeros, needs no approval. Actually joining those records is applying the fix, and that step does need your yes. A skill can therefore show you the count first and must wait for approval before it makes the join.